**"Connection failed" on a connector in Claude for M365**

"Connection failed" is the status that the Claude for M365 add-in (Claude for Excel, PowerPoint, Word, or Outlook, deployed through a third-party platform) puts on a connector when it couldn't use that connector's MCP server from the user's machine. The label doesn't give the cause, but an error message sits beneath it. To see that message, select the + button at the bottom of the chat pane, select Connectors, and read the text under the marked connector.